**Exclusive end indices in Claude citations**

An exclusive end index marks the first position after the cited range, and Claude API citations use this convention. For a PDF, a `page_location` citation of page 5 alone has `start_page_number` 5 and `end_page_number` 6. For plain text, two `char_location` citations of neighboring sentences can run from 0 to 20 and from 20 to 36. The value 20 closes the first range and opens the second, yet character 20 belongs only to the second.